Kwame's company already runs its own language model endpoint on vLLM. He manages the firm's Ankra setup and wonders whether the AI agents inside Ankra can use that endpoint, or whether he is tied to one model supplier.

The Ankra plugin for Claude includes a skill named `ankra-ai-agents` for running and governing Ankra's AI agents. Part of its scope is choosing the model provider and catalogue. The options it names are Ankra, Anthropic, OpenRouter, or an OpenAI-compatible endpoint such as LiteLLM or vLLM.

A vLLM endpoint is one of the two named examples in that last category, so Kwame's case falls within what the skill covers. With the plugin added to Claude, `ankra-ai-agents` is the skill for making that provider choice. It is also the skill for a later move to Anthropic, OpenRouter or Ankra as the provider.